**Heartbeats, token requests, and the GitHub relay certificate**

Heartbeats, token requests made with the proxy's key, and a request for the certificate authority (CA) certificate for the GitHub relay all go to Anthropic from a Claude Code proxy setup. Claude Code's download of the proxy travels that path as well. Apart from the download, these are the self-hosted Agent Proxy's own calls, and the key involved is the Agent Proxy key that identifies the proxy to Anthropic.